**Our PAC file picks a proxy for every request, so inference calls from Claude Desktop on 3P get evaluated that way too, right?**

No. Inference requests from sessions in the Claude and Code tabs come from the agent, the Claude Code engine that the app runs for each session, and they use one proxy: the single proxy resolved for your inference endpoint. That endpoint is your gateway URL or the provider endpoint for Google Cloud's Agent Platform, Amazon Bedrock, or Microsoft Foundry. The proxy is resolved from the managed configuration key `egressProxyUrl` or `egressProxyPacUrl` when one is set (Claude Desktop 1.44121.1 or later), or else from the OS. If you have deployed Claude Code managed settings, inference requests follow those instead.